Two agents in Mei's newsroom system edit the same story outline on a Model Context Protocol (MCP) server. One agent's changes sometimes vanish because the other saved a version based on older text. On another day, both tried to start the same new outline at once. Mei has patched this with a lock file of her own design.

The first symptom is a lost update, and the MCP Filesystems Working Group has both problems in scope. Its charter plans to specify optimistic concurrency control for Resources, MCP's URI-addressed content. The specification work has two parts: how two writers avoid a lost update, and how a client creates a resource under a create-if-absent precondition, meaning the creation is conditional on nothing existing there already.

The charter names these goals without fixing a mechanism, so Mei keeps her own safeguard until an Extensions Track SEP (an MCP proposal) defines one.